**Q: We're still trading redlines with a vendor. Is this the stage where I should use the signature-request skill from Anthropic's legal plugin?**

Not yet. The signature-request skill in the Legal Productivity Plugin (anthropics/knowledge-work-plugins) is meant for the point when a contract is finalized and ready to sign, and its checklist asks that no redlines remain open.

The skill's description names three situations for using it. The first is a finalized contract awaiting signature. The second is verifying entity names, exhibits and signature blocks before the document goes out. The third is setting up an envelope, meaning the e-signature request, with signers who sign either sequentially or in parallel. Once you and the vendor agree on final text, those situations apply.